A writing app lets novelists choose which Claude model they brainstorm with. Its developer keeps a hand-edited list of the models that can condense a long session when asked, and has to remember to revise it.

Claude Platform can answer that question programmatically. The capability is on-demand compaction (beta), where a request to the Claude API with `"compaction": {"type": "summarize"}` returns a summary of the conversation. The request requires a model that supports the feature.

To find out whether a given model does, call the Models API with the beta header `compact-2026-09-04` and look at `capabilities.compaction` on that model. In the C# and Go SDKs the same field is spelled `Capabilities.Compaction`. The writing app can run this check for the model that a novelist picks and enable its "condense session" button according to the result.